Imagine an agent that finished a Claude Managed Agents (beta) session by saving its results under `/mnt/session/outputs/`. Collecting them starts with finding their file IDs and ends with fetching each one. For the IDs, call `client.beta.files.list` with `scope_id` set to the session's ID and the beta flag `managed-agents-2026-04-01`. Pass over entries whose `downloadable` value is false, as your mounted files are also listed. The remaining IDs go to `client.beta.files.download`, shown here in TypeScript:

```typescript
const files = await client.beta.files.list({
  scope_id: session.id,
  betas: ["managed-agents-2026-04-01"],
});
for (const f of files.data.filter((entry) => entry.downloadable)) {
  const resp = await client.beta.files.download(f.id);
}
```